**Our plugin's setup script does `brew install`, a `git clone`, and `npm config set`. Is any of that OK for the Claude plugin directory?**

All three have to go. `brew install` and `git clone` are examples of commands that fetch code another way, and `npm config set` is an example of a command that changes a package manager's settings. In a hook, a skill's `` !`…` `` line, or a script, each kind is reported as **Installs code in a way the directory can’t check**. For an organization with Verified status, the scan refuses a new plugin containing one, and an update that adds one.

For code you were fetching, ship it inside the plugin or ask people in your README to install it themselves. The settings change should simply be removed.